Getting prompt caching onto a PHP tool's output means writing four keys yourself when the Claude SDK's beta tool runner is in use: the block type, the ID of the call being answered, the output of running the tool, and the cache marker. The runner has no callback for altering the block it would generate. For a tool call `$block` and a tool `$searchDocuments`, the array looks like this:

```php
[
    'type' => 'tool_result',
    'tool_use_id' => $block->id,
    'content' => $searchDocuments->run($block->input),
    'cache_control' => ['type' => 'ephemeral'],
]
```

Such arrays reach the conversation through `$runner->pushMessages()`.